# Briefing: The On-Call Kit and Its Made-Up Incident Threads

**What the kit is.** The On-Call Kit, published on GitHub as `anthropics/oncall-kit`, puts Claude in a team's incident channel. According to its README, Claude investigates when an alert fires and posts a first-pass diagnosis with a link behind every claim. A human decides what to do, and Claude then watches the fix land and records what was learned. The repository is a reference implementation that is not maintained and does not accept contributions.

**How it is set up.** The kit contains playbooks, templates and a guided setup that drafts the playbooks from a team's own incident history. Its skills, which are markdown instruction files telling Claude how to do one job, name no specific vendor. They refer to capabilities such as the metrics source or the pager, and a generated file, `STACK.md`, maps each capability to the tool that the channel has connected.

**What the fixture threads are.** Besides this material, the repository ships a test-fixture corpus of incident threads under `test-fixtures/corpus/threads/`. An example is `INC-2024.md`, whose title line includes the label "FICTIONAL — test fixture". It is written as a chat exchange: a bot announces a `runner-orphans` alert, a responder investigates, names the root cause as "orphaned agents accumulating slowly", applies a fix, and resolves the incident once metrics return to baseline.

**What to keep in mind.** `INC-2024.md` has the look of a real channel log, with a date of 2026-05-28, a timestamp and a named responder, but the story is made up. It is not a record of a real incident and should not be cited as one.